**How to keep an async tool loop going after `end_turn` (Claude Messages API)**

With async tools, your application answers a slow tool call with a `tool_result` that has `status: "running"` and sends the real output later as a late result, which is another `tool_result` with the same `tool_use_id`. Claude may finish its turn before that output exists. It might be reporting on one call while a second call runs, or it might be answering the user. You will see `stop_reason` set to `end_turn` and no tool call in the response. Treat this as an ordinary point in the conversation, because the work is not over.

A loop that exits here never delivers the result. Make the exit condition "no call is running", and handle the pause like this:

1. Wait in your own code until one of the running calls has a result to send. Claude made no call to the `wait` tool (its way of pausing for results) in this case, so you have no wait call to answer.
2. Send a `user` message that contains the late results.
3. Handle the response as usual. Claude may call tools, or it may end the turn once more.
4. Repeat while any call remains running.

The message in step 2 has the `user` role, but it only carries tool output. Never count it as the user approving a risky call.

Put a limit on step 1. The API measures no timeout, so choose one yourself and make it longer than your slowest tool takes. Once the limit passes, end the running calls early with a `failed` result, and stop the underlying work in your own code.